**I set up a break reminder and quiet hours in Claude a while back and my schedule has changed. How do I get rid of them?**

Return to Settings > Wellbeing, or Settings > Time and focus if you have the older Settings layout. The two controls are removed in different ways. For the break reminder, the nudge you get after a set amount of daily time with Claude, clear its dropdowns. For quiet hours, the windows you reserved for something else, click a selected day to deselect it, which removes quiet hours from that day. The same page lets you edit either setting if you only want to adjust it. Both features are in beta on Free, Pro, Max, and Ultra plans.